**Code review checklist, please: what must I strip from a Claude Messages API request before it goes into a batch?**

For the Message Batches API (asynchronous processing at 50% of standard prices), a request inside a batch can't set any of these:

- `stream`
- `speed`
- `fallbacks`
- `max_tokens: 0`

It also can't use async tools, meaning the wait tool or a `status` on a `tool_result`.

Java reviewers should not rely on autocomplete here. The restriction holds even where the Java SDK builder has a method for the setting, so the method's presence proves nothing. Most other Messages API features do work in a batch, including vision, tools and caching, so images, tool definitions and caching can stay.